Who hears from Anthropic when your own storage bucket fails a check depends on the platform. On Claude Platform on AWS and Claude Models on Google Cloud (Anthropic managed), the message usually reaches whoever completed your organization's setup. Elsewhere, members able to manage encryption keys usually receive it. These failed-check emails belong to customer-owned storage in the Enterprise Frontier Safeguards beta, and they also cover **Draining** buckets, which no workspace uses now but one did earlier.